**Q: Am I right that the "For the conversation" part of a claude-for-legal matter briefing only shows up if I say why I want the briefing?**

Yes, that is how the `matter-briefing` skill in the litigation-legal plugin is written. If you state a purpose, for example "brief me before the call with outside counsel", the skill tells Claude to tailor this final section to that purpose. It then covers questions to ask, decisions to get and updates to extract. If you request the briefing without giving any purpose, the instruction is to omit the section, so the template's content ends with the open questions before the closing next-steps decision tree.